**Which Anthropic tools trace work items in a self-hosted sandbox**

A team that runs a self-hosted sandbox and wants OpenTelemetry traces of its work items gets them from the Python, TypeScript, or Go version of the Anthropic SDK, or from the `ant` command-line tool. In a trace, these spans show the kind `INTERNAL`, unlike the SDK's spans for requests, which are `CLIENT`. The span to look for is named `anthropic.environment.work`.